The `claude-api` Agent Skill has two subcommands for Claude Managed Agents (beta). `managed-agents-onboard` runs an interview-driven walkthrough for setting up a new Managed Agent. `managed-agents-secure` performs a read-only check of an agent's settings against the "Secure your Managed Agents deployment" guide, and it is available in the skill bundled with Claude Code.

```text
/claude-api managed-agents-onboard
/claude-api managed-agents-secure
```